Priya likes to skip the empty prompt and start work straight from her shell, often pasting a ticket title between the quotes:

```bash
claude "fix the login bug"
```

She wonders whether hidden characters in a pasted title slip through this way, since she never presses Enter inside Claude Code.

They don't. Claude Code's removal of invisible characters, such as tag characters, bidirectional controls, and zero-width spaces, also applies to a prompt passed on the command line. Claude Code removes the characters, shows a notice, and sends the cleaned prompt.

One exception applies. If the cleaned prompt would begin with `/`, Claude Code doesn't send it. It places the text in the input box instead, where Priya can review it and send it herself.